Raj has been researching his family history with Claude in a single chat, adding letters and census notes for weeks, and the conversation can't grow any further. He assumes he must wait a few hours and try again. Waiting for a reset is the remedy for a usage limit, and this is a length limit. Length limits relate to the context window, the amount of information Claude can work with in one chat, and they control how long a single conversation can become. Raj has two ways forward. He can start a new conversation, or he can use a feature like projects to work with larger amounts of information more efficiently. Projects suit his growing archive because they use retrieval-augmented generation (RAG), loading only relevant content into the context window.